Kay Zhu, CTO of Genspark, compared the company's old workflow architecture to a train in Anthropic's Genspark customer story: "If everything goes well, the train runs very fast. But if something goes wrong, the train gets flipped." He likened the Super Agent, Genspark's agent that uses Claude to coordinate tools, to "an experienced driver with a GPS and a goal in mind" who finds a way past detours and obstacles. On competition, Zhu said, "Nobody really has a moat anymore," and "The moat is execution speed."